A sports-analytics tool writes a match recap of about 2,000 tokens for every game. For league matches it sends a brief stats sheet, and for finals it sends the season's full play-by-play, some 150,000 tokens. The recaps are equally long, yet those for finals cost more to write.

On Claude Haiku 5.5, the price of output tokens is set by the size of the prompt. Output costs $0.50 per million tokens when the prompt is up to 100,000 tokens, and $2.50 per million tokens when the prompt is over 100,000 tokens.

A 2,000-token recap therefore costs $0.001 in output after the short stats sheet and $0.005 after the long play-by-play. The developer's cost function should look at prompt length first and then select the output rate. Trimming the finals prompt to 100,000 tokens or fewer brings back the $0.50 rate.